Model-specific guidance, one part of Anthropic's "Prompting best practices," points to a separate prompting guide per model. The Fable line has guides for Claude Fable 5.2, 5.1 and 5. The Sonnet line has them for Claude Sonnet 5.6, 5.5 and 5. The Opus line has them for Claude Opus 5.6, 5.5, 5 and 4.8, and Claude Haiku 5.5 has one as well. Each guide describes where its model behaves differently. The recommended reading order is your model's guide first, followed by the general techniques.